Diego maintains an open-source mapping library whose coding conventions sit in a file named AGENTS.md. For months he has copied that text into a second file, CLAUDE.md, so that Claude Code would pick it up, and the two copies keep drifting apart.

Claude Code 2.1.277 (September 18, 2026) added AGENTS.md support, which removes the need for the duplicate. When a project has no CLAUDE.md, Claude Code reads AGENTS.md in its place. The condition matters: this fallback applies to projects without a CLAUDE.md, so Diego should merge anything unique from his copy into AGENTS.md and then delete the copy.

If he wants different behavior, he can open `/config` in Claude Code and change it under "Project instructions". Contributors can run `claude --version` to see whether their install has reached 2.1.277.